**Knowing when an agent arrives or disconnects in a Zoom cobrowse session**

To learn an agent's display name and user ID on joining, an application using the Zoom Cobrowse SDK reads `agent.name` and `agent.userId` from the object given to its callback:

```javascript
cobrowse.on('agentJoined', (agent) => {
  // agent.name - Agent display name
  // agent.userId - Agent user ID
});
```

A disconnection is reported separately, again with an agent object as the argument. The Zoom plugin's API reference in Anthropic's `knowledge-work-plugins` repository names the arrival event `agentJoined` and the disconnection event `agentLeft`.